# How Claude Tag works with GitHub

Claude Tag lets teams work with Claude in Slack workspaces, channels and direct messages. For code work, it gives Claude a GitHub identity of its own, called the Claude GitHub App. When Claude opens a pull request from a channel or a DM, the author shown on GitHub is Claude, not one of the people on the team.

## When a team needs it

GitHub access is optional. It matters only if a team plans to hand Claude code work, which means branches, pull requests, review, or following up on CI. An organization whose teams won't ask Claude for any of these can leave GitHub unconnected.

## App versus token

The two Git hosts are set up differently. With GitHub, Claude Tag relies on an installed app, the Claude GitHub App. With GitLab, access comes through a service-account token instead of an installed app, so the GitHub procedure doesn't carry over to a GitLab team.

## Two stages of setup

Configuration has one organization-wide step and one step that repeats:

1. **Link once.** An admin connects GitHub a single time for the whole Claude organization.
2. **Choose repositories per place.** After linking, admins decide which repositories Claude can use in each workspace and each channel.

As an illustration, a company with a mobile channel and a backend channel links its GitHub organization once. It then gives the mobile channel the mobile app's repository and gives the backend channel the API repository. Pull requests Claude opens from either channel appear under the Claude GitHub App's identity.